**Working within Block requests that mint new credentials (Claude Tag)**

**Block requests that mint new credentials** is a Claude Tag option on a connected Google Cloud identity, and it can refuse a request that Claude needs. If that request doesn't create or read credentials and doesn't change who has access, ask Claude to send it in a form the block allows. Two examples are separate calls instead of a batch, and REST instead of gRPC.